**Reference card: `web_search` and `web_fetch` across Claude Managed Agents environment types**

How far the environment constrains an agent's two web tools depends on its type and, for `limited` (deny-by-default) networking, on the contents of the `allowed_hosts` list.

| Environment setup | `web_fetch` | `web_search` |
| --- | --- | --- |
| `limited`, host matched by `allowed_hosts` | Not blocked by the environment | Not filtered out by the environment |
| `limited`, host not matched | Error result returned to the agent | Results from that host omitted |
| `limited`, no hosts listed | Never returns a page | Never returns a result |
| `unrestricted` | Not limited | Not limited |
| Self-hosted | Not limited | Not limited |

**The empty-list row has no workaround through flags.** Setting `allow_package_managers` or `allow_mcp_servers` to `true` changes nothing there, as neither adds a host for the web tools.

**The last two rows leave control to the agent toolset.** With `unrestricted` networking or a self-hosted environment, the environment does not narrow what the tools can reach.

**If the job has no use for the web,** set `enabled: false` on each tool's `configs` entry in the agent toolset.

**If the job does use the web,** name the sites twice. First, list them in the `allowed_hosts` of the `limited` environment, bearing in mind that this opens the same hosts to the sandbox. Second, list them in the tool's `allowed_domains`, or set `blocked_domains` to shut particular sites out. Both domain lists go on the same `configs` entry as `enabled`.